**Claude picks the upload path, not some outside user, so can't I hand it straight to my browser automation?**

That would open a way to steal files. With the browser use tool (`browser_toolset_20260801`), Claude writes `file_upload` paths while reading untrusted pages. If the implementation is unrestricted, a malicious page could direct the upload of any file your executor (the code running the browser calls) can read, to a site that page controls.

Leave the member at its disabled default until the executor does two things. First, it resolves every path, following symlinks and `..` segments. Second, it rejects anything that lands outside a dedicated, allowlisted upload directory containing only files meant for the task. Apply the directory check to the resolved path.